**How the `build-agent` skill reads a task the owner has already shown**

Anthropic's Small Business plugin, published in the GitHub repository anthropics/knowledge-work-plugins, contains a skill called `build-agent`. One of that skill's reference files, `reference/capture.md`, is titled "Capturing the Task". It guides Claude in gathering what it needs to know about a business owner's task so that the task can be built into a new skill. The stated goal is "a complete picture without an interrogation", and the reason given is that owners abandon the process halfway through if it feels like filling in a form.

The best case, in the guide's terms, is that the owner has just walked through the task in the current conversation. The transcript then serves as the specification, and Claude is told not to start over with questions. Four things are to be extracted from it. The sequence is what happened, in order. The sources are every file, system or place that data came from. The decisions are every point at which a judgment was made. The corrections are everywhere the owner said "no, actually".

Of these four, the guide ranks corrections as the most valuable. A correction encodes a rule that the owner would never have thought to state, because to the owner it is obvious. The illustration given is "No, skip anything under USD 50", a business rule that would not have surfaced in any interview.

Similar reasoning sits behind the guide's limit on questioning. Claude is to ask three to five questions at most before showing a draft, since an owner who wanted to save two hours a week will not spend forty minutes specifying a skill. A wrong draft is easier to correct than a blank page, and the owner's correction yields better information than the question would have.